A marine ecologist spent a year talking through her reef survey statistics in a desktop research app that no longer lets her sign in, and she wants to reread how she chose her models. The app was the standalone Claude Science app, whose access ended on December 16, 2026 (January 8, 2027 for Enterprise). Her chats are still on the computer where she used it.

The recommended way to read them is to add them to Claude at claude.ai/move-claude-science, which doesn't require the standalone app. On Team and Enterprise, an admin may need to allow adding work first.

If she can't add them, Claude Code is the fallback, provided she is allowed to use Claude Code with those chats. Started on the same computer or server after the app is fully quit, it can read the chats and save them on her computer, along with copies of her files.